The Code with Claude session on PostVisit AI covers what its description calls the "Full loop from clinical frustration to shipped software," following a cardiologist who built clinical workflow tools with Claude. Three further topics are listed alongside that arc: EHR (electronic health record) integration, HIPAA, and the session's own argument about "why engineers matter more, not less."